A developer for a parcel-tracking chatbot gets "Anthropic could not assume the verify role" from **Test setup** in the Claude Console. Her IAM roles don't have fixed names such as `anthropic-efs-ingest`.

She is connecting an Amazon S3 bucket as customer-owned storage for Enterprise Frontier Safeguards (EFS, in beta). These checks apply when roles lack fixed names or the bucket passed before:

* Confirm that the AWS setup finished using the **Connect storage** dialog's file or values.
* Compare the AWS account ID and region she entered with where she deployed. Changing either means deleting the storage destination and connecting a new one.
* Find out where the file came from. A copy from elsewhere can produce role names the test can't locate. In that case she deletes the destination, connects another with a new bucket name, and uses the dialog's file.